**Availability of the Claude Console's new navigation**

The Claude Console's new navigation is on for every Claude Console organization. That covers both self-serve organizations and sales-managed ones. Anthropic's changelog says there is "nothing to turn on," so no setting has to be enabled first. Users see the sidebar sections and the new top bar by opening the Claude Console.